**How can I tell which model actually answered me in Slack?**

*I use Claude in our Slack channels every day, and a coworker says I can pick the model. Is that real, and how would I know it worked?*

It's real. Each reply from Claude Tag, which is Claude working in Slack on Team and Enterprise plans, is produced by a single Claude model. You pick that model by asking Claude for it in ordinary language, just as you'd give it any other task. To see which model did the work, look at the footer of the reply: it names the model that handled that reply. Those footers are how you confirm that a switch took effect. The models you're able to request depend on your organization.